On-call staff at a restaurant-inspection software firm argue over a failed batch: did the plan the agent wrote break, or did an outside tool server go down? The failure code reads `program_error`.

That code can't settle it. In Claude Managed Agents (beta), a dynamic workflow run ends with `result.error.type` `program_error` when the workflow failed: its code failed, it broke a workflow rule that is not a limit, or it let a failure on one of its threads, or in creating one, end the run.

Failures of the model, an MCP server or credentials surface elsewhere, as `session.error` on the failing thread's stream, and don't end a run by themselves. If one makes a run thread fail and the workflow lets that end the run, the outcome is again `program_error`. The staff should read the run's threads and look for `session.error` before blaming the workflow's code.